**Questions about historical `claude_code.safety_event` data**

These answers apply to OpenTelemetry records from Claude Code v2.1.307 through v2.1.311. Later versions, from v2.1.312, don't send the event.

*Which setting produced these records?*
None in particular. The safety event had no separate setting and was exported with Claude Code's other events.

*What triggered one?*
Typical cases were a check that refused a tool call or demanded a permission prompt (certain calls were excluded), a refusal of a connection or request by the sandbox's network proxy, and a hook blocking a result or the end of a turn.

*What does `"sent_back"` mean in `decision`?*
It marks a hook that blocked a result or turn end. The field otherwise holds `"accept"` or `"reject"`.

*How do I tell why a call was refused?*
Read `reason_code`. Examples include `"rule:policySettings"`, `"mode:dontAsk"`, `"hook:PreToolUse"` and `"classifier:auto-mode"`. When a managed-settings deny rule stopped a Bash command, the record shows `category` as `"managed_policy"`, `decision` as `"reject"`, `decision_source` as `"config"` and `rule_source` as `"policySettings"`.

*Why does a numeric filter on `sandbox_violation_count` fail?*
The value is a string, ranging from `"0"` to `"20"`. It tallies distinct connections or requests from the call's command that the network proxy turned away, and the tally covers a sandboxed command that finished in the foreground.

*How can I tell whether the sandbox was on?*
`sandbox_enabled` reads `"true"` when sandboxing was on for the session and `"false"` when it was not.